A customer shown only "Materials USD 11,240" and "Labor USD 7,410" can say little beyond "too expensive." The same USD 18,650 broken into equipment, electrical and controls, an access allowance, and permit and inspection lets that customer cut the allowance or supply their own permit, turning the discussion toward scope. Pricing at the level of recognizable decisions, rather than as one figure or as a list of fasteners, is the advice of the proposal-builder pricing method in Anthropic's small-business plugin.